**Writing a runbook for each label**

Noor is on call for a parcel-locker service and wants a cheat sheet that tells teammates what to click when a cloud account doesn't look finished. Her current advice, "start over and hope", ignores what Anthropic's Verification Portal already tells them.

Open the account from the **Linked accounts** page and act on its status:

- **Waiting for verification:** click **Continue verification**. The account isn't linked yet.
- **Verification failed:** click **Retry verification**. This account isn't linked yet either.
- **In progress:** wait. The link exists, and Anthropic is still sharing your existing user profiles with the account.
- **Taking longer than expected:** the link exists, but the profile sharing has stalled. If the status stays, contact the account team or Anthropic support.

Only the first two statuses have a button to click.